Suppose a company routes its Claude API traffic through an internal gateway, and the client's `base_url` points there. That intermediary might refuse a request because of one tool field, the one that makes tool-input fragments stream immediately instead of being buffered and validated. Until the upstream is confirmed to be the real Claude API, tools should be defined as below, with `eager_input_streaming` absent.

```json
{
  "name": "search_database",
  "description": "Call this when the user asks for stored records",
  "input_schema": {
    "type": "object",
    "properties": {"query": {"type": "string", "description": "Search terms"}},
    "required": ["query"]
  }
}
```